Claude for Excel improved at working across spreadsheet tabs, Anthropic's Alice Fong reported in May 2026. It had gone from being unable to follow references across tabs to being able to trace a balance sheet that won't balance through multiple tabs and find the root cause. Fong also described a habit for financial models she has not seen before: she asks Claude to summarize the key drivers and flag structural issues before she invests time in the model.